Never deleting projects and never publishing anything for the user are two commitments made in the Claude marketplace listing of a connector for search engine optimization research. The same listing sets conditions on use: the first step is to connect an account with the service, and access to data stays within the limits of the user's plan there. The service is Ubersuggest, and the connector is the Ubersuggest plugin for Claude.